An instructor at a programming bootcamp is preparing a lesson on how Claude Code uses tools. A student has asked whether Claude always works one request at a time, or whether it can bundle several actions together.

Both patterns exist. Without Code Mode, Claude requests tool calls such as Bash, Read, or Edit directly, and it reads each result before deciding what to do next. With Code Mode, an experimental opt-in that Anthropic announced for Claude Code on November 12, 2026, Claude writes JavaScript that makes several tool calls in one step.

The instructor can present the contrast this way: the direct pattern is request, read, decide, and the Code Mode pattern is code that carries out multiple calls together. Code Mode is off by default, so students see the direct pattern unless they enable it.